**Q: I already use Claude Code daily. Which of its features does the Cookbook's chief of staff example rebuild in code, and what is this "Claude Code SDK" it mentions?**

"Claude Code SDK" is the name that the Claude Cookbook notebook, published September 12, 2025, gives the SDK in its prose; its Python code imports from `claude_agent_sdk`. The SDK offers Claude Code's capabilities in a programmatic, headless way. The notebook builds its multi-agent system from seven features:

- Script execution with the Bash tool
- Persistent memory and instructions with CLAUDE.md
- Custom output styles for different audiences
- Plan mode, which proposes a plan for approval before acting
- Slash commands, which expand into full prompts
- Hooks, used for audit logging and guardrails
- Subagents for specialized tasks

Together they form an AI Chief of Staff for a 50-person startup.